**Decision guide: choosing spend limits for Claude Enterprise**

A spend limit caps how much usage can be consumed on a Claude Enterprise plan. Four questions shape the setup.

**Do you want to cap the whole organization, specific people, or both?** An organization-level limit is the maximum spend for all usage across the organization. An individual-level limit is the maximum spend for one specific user. The levels are hierarchical: a user can't exceed their individual limit or the organization limit, whichever is lower.

**Are you on a self-serve plan?** Limits there operate alongside the prepaid credit balance. A user who hits their individual limit, or the organization limit, stops being able to use Claude even when credits remain. Owners can adjust the limits at any time.

**Are you on a sales-assisted plan?** Reaching a limit halts usage until the next billing period begins or an owner raises the limit. Pick thresholds knowing that blocked people wait for one of those two events.

**Would you rather have no cap?** Owners can set limits to "unlimited." That choice removes the ceiling and leaves the charges in place, because all consumption is still billed. Billing for usage can't be disabled at all, since usage-based pricing is a core part of the Enterprise plan.

| Goal | Setting |
|---|---|
| Bound total spend | Organization-level limit |
| Bound one person's spend | Individual-level limit |
| Remove the ceiling and pay for everything consumed | "Unlimited" |

For advance warning, Claude Enterprise has spend limit notifications, which send alerts when users or the organization approach the configured spending thresholds.